A school district's hardware coordinator looks after desk phones in classrooms, lobbies and meeting rooms, and wants one report showing what equipment exists on Zoom and which firmware updates are available.

The Zoom plugin in Anthropic's knowledge-work-plugins repository has a Classic OAuth Scopes reference that ties these reads to `phone:read:admin`, the scope (named permission) described as "View all users' phone information". Equipment comes from List devices, Get device details and List Smartphones. Provisioning and updates come from List provision templates, Get a provision template, List firmware update rules, Get firmware update rule information, List updatable firmwares and List activation codes. For common areas, the scope lists List common areas, Get common area details and Get common area settings. For rooms, it lists List Zoom Rooms under Zoom Phone license, Get a Zoom Room under Zoom Phone license and List Zoom Rooms without Zoom Phone assignment.